With three hundred entries to cover, a film festival's programmer has Claude write long essays for the printed catalog. She runs the script from the venue, where the Wi-Fi cuts out without warning, and every cut kills a call that had been working for many minutes. Her current fix is to rerun the script and hope.

Claude Platform has two better routes for long-running Claude API requests, especially those over 10 minutes: the streaming Messages API and the Message Batches API. A large `max_tokens` value, which allows a long output, should not be set without one of the two.

The Message Batches API suits this venue. She polls for results, so no connection has to stay up uninterrupted while Claude works. That helps manage the risk from an unreliable network.